`list` and `update` on `client.beta.organization.claude_tag.slack_channels` are the two Python SDK calls for changing a Slack channel's Claude Tag settings. The first finds the channel by Slack's IDs and yields its `slch_` ID in `page.data`, which should be stored. The second takes that ID with only the settings to change.

```python
client = anthropic.Anthropic()

page = client.beta.organization.claude_tag.slack_channels.list(
    slack_workspace_id="T01ABCD2EFG",
    slack_channel_id="C05HJKL6MNP",
)
for channel in page.data:
    print(channel.id)

client.beta.organization.claude_tag.slack_channels.update(
    "slch_011CZkZmRt4vNq8sHbYw2KdX",
    settings={"enabled": False},
)
```

The Claude Tag API is a beta for Claude Enterprise organizations only.